# Hardening a tool loop for Claude Sonnet 5.6 in Python

This how-to is for a Messages API agent that was built on Claude Sonnet 4 and now targets Claude Sonnet 5.6.

**Step 1: Parse arguments properly.** Tool call arguments can be escaped differently than on Claude Sonnet 4.5, Sonnet 4 or Haiku 4.5. Replace regular expressions and string slicing with a standard JSON parser:

```python
import json

args = json.loads(raw_arguments)  # raw_arguments: the JSON text of one tool call
```

**Step 2: Audit exact matches.** Relative to Claude Sonnet 4, string values also keep their trailing newlines. A comparison such as this one can then fail:

```python
if args["command"] == "status":  # False when the value is "status\n"
    ...
```

Decide per field whether the newline matters.

**Step 3: Protect results from context editing.** The `clear_tool_uses_20250919` strategy clears old tool results from context. Claude 5.5 and earlier models receive a warning first, but Claude Sonnet 5.6 does not, so it might fetch the same data a second time. It can also make up values that were cleared, as Claude Sonnet 5.5 can. Verify that the agent holds on to the results that later steps depend on.

**Step 4: Retire tools with a block.** Omitting a tool from a later request's `tools` counts as editing earlier turns. When that produces no error, Claude Sonnet 5.6 might still call the tool. Send a `tool_removal` block (beta) for the purpose.

**Step 5: Use the mid-conversation features.** Claude Sonnet 5.6 lets you add system messages after a conversation has begun and, in beta, change tools. Both abilities are new for code coming from Claude Sonnet 4.